**Q: I'm writing worktree hooks for Claude Code. Do `WorktreeCreate` and `WorktreeRemove` return the usual decision JSON?**

Neither follows the usual pattern. `WorktreeCreate` decides by returning a path. A command hook prints the worktree path on stdout, so it can't return JSON, while an HTTP hook returns the path in `hookSpecificOutput.worktreePath`. If the hook fails or the path is missing, creation fails.

`WorktreeRemove` relies on the exit code alone. Any non-zero exit code makes the removal fail if the directory still exists afterward. Claude Code discards JSON output from this event, so printing `decision: "block"` from a `WorktreeRemove` hook has no effect.